**Questions and Answers: Handling PR Feedback with Qodo Skills**

*What is Qodo Skills?*
It is a plugin for Claude Code found in the claude.com marketplace. The listing presents it as AI agents that bring four kinds of check into the software development lifecycle (SDLC): code quality, testing, security and compliance.

*Which part of the plugin deals with pull request feedback?*
Of the plugin's two core skills, `get-qodo-rules` and `qodo-pr-resolver`, the second handles feedback on a pull request (PR).

*Where does `qodo-pr-resolver` find the issues?*
It pulls Qodo review comments from open pull requests.

*How does a user start it?*
The user says "resolve pr", "qodo fix" or "fix qodo issues". The phrase should be said while on a branch with an open pull request.

*What happens after the phrase is said?*
The resolver displays the outstanding issues. It then offers a choice between manual review and auto-fix mode.

*Do the issues have to be fixed interactively?*
No. The listing states that `qodo-pr-resolver` lets the user fix issues either interactively or in batch mode.

*Does the skill do anything beyond the fixes themselves?*
Yes. It comes with automatic commits and with summary comments on the PR.

*Is the other core skill used for the same job?*
No. `get-qodo-rules` is concerned with a team's coding standards, while resolving Qodo review comments belongs to `qodo-pr-resolver`.